**No token is needed to disconnect a customer**

A developer who no longer has a customer's tokens can still end the connection, because Claude Platform OAuth also revokes by connection ID or by user profile ID. One request names one target, so the app chooses among `token`, `connection_id`, and `user_profile_id` and sends its client authentication parameters alongside. An OAuth library that adds `token_type_hint` causes no problem: the value is accepted and disregarded. All of this goes in a `POST` to the revocation endpoint, `https://auth.claude.com/v1/oauth/revoke`. Claude Platform OAuth is a Beta Service and might not be suitable for production use.